**Separating unassigned usage from untagged usage**

You may need to tell usage that isn't attributed to any project from usage in a project that lacked a tag value. Grouping a Usage and Cost Analytics API request by project and by project tag together does this. Rows missing the project ID also miss the tag value, whereas the other kind keeps its project ID and misses only the value. Finding a few such rows is normal in this beta reporting feature.